Before hunting for a bug after the Claude API drops a thinking block, check whether the conversation changed models. A switch to a model that is unable to read the block produces a drop that your code did not cause, and the Messages API labels it `model_binding_mismatch`. A rewrite of something already sent, such as an old tool result trimmed later, is a change in your history and is labeled `prefix_binding_mismatch`. Both labels are `reason` values in `input_transformations`, returned under the beta header `thinking-binding-controls-2026-08-01`.